Enterprise Frontier Safeguards (EFS) comes with a scope limit on Claude Platform, where it is in beta: it is for the organization's internal use only. The exception is a company that Anthropic approves to offer EFS to its customers. Such a company falls under different rules for Access Transparency, the feature that records Anthropic personnel access to covered data, but those rules apply only in the organization carrying the customers' traffic.